# Questions and answers on networking in the Kubernetes Operations example skill

The answers below give the advice of the Kubernetes Operations example skill, part of the advanced plugin example in Anthropic's plugin-dev plugin.

**Which Service type fits which job?**
ClusterIP serves internal communication. NodePort and LoadBalancer both give external access, the first for non-production use and the second for production.

**What does Ingress add?**
Ingress does HTTP/HTTPS routing. It supports path-based and host-based routing, TLS termination and load balancing.

**A service can't be reached. What should be checked?**
The skill's checks are `kubectl get svc` and `kubectl get endpoints`. The things to look for are a service with no endpoints or a wrong selector, and the fix is to confirm that the pod labels match the service selector.

**What if the pods themselves never start?**
That is a separate entry in the troubleshooting guide. The output of `kubectl describe pod <name>` should be read for image pull errors and resource constraints, which are addressed by verifying the image name or increasing resources.

**How is communication between pods restricted?**
A NetworkPolicy under `networking.k8s.io/v1` does this. The skill's sample, named `api-allow`, lets `app: frontend` pods reach `app: api` pods, and its `spec` reads:

```yaml
spec:
  podSelector:
    matchLabels:
      app: api
  ingress:
    - from:
      - podSelector:
          matchLabels:
            app: frontend
```

**Does the skill also harden the pods behind the service?**
It advises running as non-root, using a read-only root filesystem and dropping unnecessary capabilities. Its sample `securityContext` sets `runAsNonRoot: true`, `runAsUser: 1000` and `readOnlyRootFilesystem: true`, and lists `ALL` under `capabilities.drop`.